**Deciding whether a thread with fallbacks can continue**

After each response on a Claude API message thread (beta) that uses the `fallbacks` parameter, your code has to decide whether to continue from the response `id`. The stop reason comes first: `"refusal"` and `"schema_enforcement_failed"` each need separate handling. For any other `stop_reason`, find out which model answered. The evidence sits in `usage.iterations`, which a stream delivers in its final `message_delta` event. A `fallback_message` entry there means a fallback model was the author, while its absence means the thread can proceed normally.